A `400 Bad Request` from a Claude deployment on Microsoft Foundry can be intended behavior when the deployment is hosted on Azure and the request uses a feature that this hosting option lacks. Claude Code recognizes such deployments and adjusts the features it uses without manual configuration. Among the features that trigger the error are the Files API, programmatic tool calling, Agent Skills and code execution, all of which work once the deployment is hosted on Anthropic.